# How to set up a design system for Claude Design

A design system keeps the work your organization creates in Claude Design consistent with your brand, typography, color palette, and component patterns. These steps are written for designers on Team and Enterprise plans.

**Before starting, choose the people.** Bring in designers from brand design and from product design. Working together, the two groups can make sure the system covers brand identity as well as product UI patterns.

**Then work through four steps.**

1. Check whether Design systems is turned on in Organization settings > Artifacts. If it's off, ask an Owner to turn it on.
2. Collect brand assets. Codebases, slide decks, and other design references all qualify.
3. Create the design system, either from a chat or from Claude Code.
4. Validate the result by confirming that the designs Claude generates are consistent with your brand.

**Next, involve an Owner again.** Creating a design system is open to anyone who has access to design systems. Two actions are restricted, however: sharing a design system with everyone in the organization and setting the default. Only an Owner or Primary Owner can do either, so plan to hand over the validated system at this point.

**After the default is set,** it is preselected whenever someone starts a new design. Colleagues don't have to upload brand assets themselves, and they can begin creating right away.

If your company runs more than one brand, or if sub-teams have different needs, you aren't limited to one system. An organization can hold multiple design systems in Claude Design.